A biotech founder is weighing four product ideas and wonders which FDA application each would lead toward: a copy of a marketed pill, a patch version of an existing tablet, a brand-new molecule, and a biologic. Anthropic's clinical-trial-protocol skill, in the anthropics/healthcare GitHub repository, handles this in its pathway decision, Step 2B.2, which sends a drug or biologic to one of four research tracks.

A generic of an approved drug goes to the ANDA (Abbreviated New Drug Application) track, Step 2B.3a. A modified approved product, meaning a new dose, route, indication or formulation, goes to the 505(b)(2) track, Step 2B.3b. A new chemical entity follows the NDA (New Drug Application) track, Step 2B.3c, and a biologic follows the BLA (Biologics License Application) track, Step 2B.3d. Each track names its own databases and details to extract. The skill's output is not regulatory advice.